**Questions and answers about Spara for a sales team**

*Who does Spara say it is for?*
Spara's Claude Marketplace listing addresses go-to-market (GTM) teams, "from high-growth startups to the Fortune 500." Spara describes itself there as the platform for agent-led growth.

*What happens to the sales reps?*
According to Spara, reps stay focused on the deals that need them while AI agents work across the full sales cycle. The company's claim is that teams win more revenue with this arrangement.

*Which tasks do the agents take on?*
The listing says Spara agents engage and qualify every website visitor and run interactive AI product demos. It adds that they reactivate dormant leads, follow up after events, and handle customer onboarding.

*Does the Spara plugin include tools named for leads?*
Yes, it has two. One is `get_lead`, in the singular, and the other is `list_leads`.

*Are there tools named for conversations?*
The plugin lists `get_conversations` and `list_conversations`.

*What about data fields?*
Two tools cover fields by name: `list_crm_fields` and `list_data_model_fields`.

*How many of the plugin's tools do those three pairs account for?*
The lead, conversation and field tools come to six of the 21 tools that Spara lists in the Claude Marketplace.